An engineering manager keeps a wiki page asking each new hire to connect the company's internal search tool to Claude Code by hand. Half of them skip it. She would like everyone to receive it automatically, but she doesn't want to take away the tools her developers have connected themselves.

Claude Code's `managedMcpServers` managed setting fits. It gives every user a set of remote MCP servers without taking exclusive control of MCP, so users keep the servers they added and get the organization's in addition. That is the difference from `managed-mcp.json`, under which servers that users configure in Claude Code don't load. Her administrator adds this to managed settings:

```json
{
  "managedMcpServers": {
    "search": {
      "type": "http",
      "url": "https://search.example.com/mcp"
    }
  }
}
```

The setting requires Claude Code v2.1.259 or later. Earlier clients ignore the key, so anyone on an older version must upgrade to receive the server.